# How to Add Tracing to a Batch Script That Calls Claude from TypeScript

A script greets Claude once per run through the Anthropic TypeScript SDK, and you want each run recorded in OpenTelemetry as a span (one timed operation) with a conversation ID on the request. Assume that `provider` is a `TracerProvider` from `@opentelemetry/sdk-trace`, and that `trace` and `propagation` are imported from `@opentelemetry/api`.

1. **Move registration to the start.** Run `trace.setGlobalTracerProvider(provider)` ahead of the first SDK call that should appear in traces. If the script makes a warm-up request that you also want traced, registration goes above that request too.

2. **Add a propagator yourself.** A propagator is what the SDK uses to send the `traceparent` and `baggage` headers, and `TracerProvider` registers none. Supply it with `propagation.setGlobalPropagator(...)`. In the same place, register a context manager with `context.setGlobalContextManager` so that SDK spans can nest under yours.

3. **Open a span around the request.** Get a tracer by name, then await the SDK call inside `startActiveSpan`.

4. **Tag the request.** Put `conversationId` under `openTelemetry` in the request options, the argument that follows the body.

Steps 3 and 4 together:

```typescript
const tracer = trace.getTracer("my-service");

await tracer.startActiveSpan("nightly_greeting", async (span) => {
  try {
    await client.messages.create(
      {
        model: "claude-opus-5-6",
        max_tokens: 1024,
        messages: [{ role: "user", content: "Hello, Claude" }],
      },
      { openTelemetry: { conversationId: "conv_42" } },
    );
  } finally {
    span.end();
  }
});
```

Check two things in the result. The object containing `conversationId` is separate from the object containing `model`. The call to `span.end()` is in a `finally` block, so a request that throws still leaves `nightly_greeting` ended.